An assistant that must find pages and then read them needs a search capability and a retrieval capability. The Claude API supplies both as server-side tools. With a Claude 4.6 or later model, the versions shown below come with dynamic filtering already active: code written by Claude filters the results ahead of the context window, with no extra setup and no beta header. Each definition has only a `type` and a `name`, and the types are `web_search_20260318` and `web_fetch_20260318`.

```json
"tools": [{ "type": "web_search_20260318", "name": "web_search" }, { "type": "web_fetch_20260318", "name": "web_fetch" }]
```